Prompts and tool calls are checked by default and files are not: that is the starting position of Inference hooks in a Claude Enterprise organization. The two kinds of traffic that reach the AI security server (the server that returns allow or deny verdicts) are governed by **Check prompts and tool calls** and **Validate tool calls**, both on. File frames come from the beta switch **Check files**, and whole files from **Send file content**, both off. Even the switches that start on stay silent until **Enforce verdicts**, the main control, is turned on.